**`https://api.anthropic.com/v1/skills` with curl**

`https://api.anthropic.com/v1/skills` is the Claude API address of the Create Skill endpoint. The curl request below posts multipart form-data, authenticates with a bearer token from `$ANTHROPIC_API_KEY`, and uploads a file in `files[]`. In the example 200 response, the returned Skill object has `source.type` set to `"custom"`, meaning authored by the platform user and private to their workspace.

```bash
curl https://api.anthropic.com/v1/skills \
    -H 'Content-Type: multipart/form-data' \
    -H 'anthropic-version: 2026-10-21' \
    -H "Authorization: Bearer $ANTHROPIC_API_KEY" \
    -F 'files[]=@/path/to/file'
```